Before building an approval screen, an engineer at a workflow-automation platform stops to ask who decides which customers qualify. The platform runs on the Claude API, gives each end customer (a customer who uses Claude through the platform) a user profile, and offers zero data retention (ZDR).

Claude Platform has two paths for ZDR eligibility. On one, the platform itself checks which end customers are eligible. On the other, Anthropic has told the platform that its end customers apply to Anthropic for ZDR, and the platform doesn't check them. The second path depends on Anthropic having said so, which is the thing to confirm before writing the screen. Offering ZDR in promptable offerings on certain models also involves accepting terms that cover the end customers' traffic and splitting traffic into workspaces.